**First week with the Anthropic Python SDK. I want a one-word label for each support ticket, with no reasoning step. What does that code look like?**

Pass `thinking` to `client.messages.create` on the Messages API, then print the text blocks. This version uses Claude Haiku 5.5:

```python
client = anthropic.Anthropic()

prompt = (
    "Classify this support ticket as billing, bug, or feature "
    "request. Reply with the label only: The export button "
    "crashes the app."
)

response = client.messages.create(
    model="claude-haiku-5-5",
    max_tokens=1024,
    thinking={"type": "disabled"},
    messages=[{"role": "user", "content": prompt}],
)

for block in response.content:
    if block.type == "text":
        print(block.text)
```

For Claude Sonnet 5.5, change two arguments: `model="claude-sonnet-5-5"` and `thinking={"type": "between_tools"}`. Both models turn off thinking only at `high` effort or lower. Try `low` effort with thinking on first, and turn thinking off if you measure that the task is still too slow.